Managing a sandbox is work that a developer can leave to Anthropic when Claude has to run code. The Claude API offers a container hosted by Anthropic that already includes sub-tools for files and for bash, so the developer's application executes none of the code itself. The standalone bash tool is different, as it is client-side and the developer's own harness runs its commands. The server-side tool that provides the hosted container is code execution.